**Q: Any edge cases where `"mode": "ro"` in Claude Desktop on 3P's `allowedWorkspaceFolders` enforces less than usual?**

Two are worth knowing. As a baseline, `ro` lets Claude view a listed folder without changing it, and in Code it mostly limits file tools, not shell commands.

The first case involves Claude Code managed settings. In Code, a device or SSH host that has them limits only file tools, unless those settings set `parentSettingsBehavior` to `merge`.

The second involves Claude's own data. A read-only folder that holds it, such as the home folder, is enforced in tasks only, so the mark doesn't protect it in Code. A home folder shouldn't be listed anyway, since it holds SSH keys and shell start-up files.

For a folder that must not change, use operating system permissions.